# Four mistaken beliefs about sensitive data in the Anthropic Terraform provider

Terraform state is the record that Terraform keeps of the resources it manages. The beliefs below are easy to hold when starting with the Anthropic Terraform provider (beta), and each one is wrong.

## "Sensitive values are kept out of state"

The sensitive marking affects plan output only. Terraform saves everything you configure to state in plain text, sensitive values included. Values that aren't marked also appear in plans, and from there in CI logs and pull-request comments.

## "Organization state has no secrets, so it reveals nothing"

It's true that state for organization resources contains no secrets. It still describes how your workspaces and service accounts are laid out, lists your federation issuers and rules, and records your encryption keys' identifiers along with the endpoint URLs and header names of your OpenTelemetry destinations. A reader can learn which people and which service accounts are able to act in your organization.

## "Every skill file is copied into state"

That depends on how the `file` block of the `anthropic_skill` resource is written. With `source`, a path on disk, state keeps just a hash of the file. With `content`, the text sits in the configuration and state stores it in plain text.

## "A static token is as good as OAuth for a vault credential"

An `anthropic_beta_vault_credential` keeps its secret out of state through write-only arguments, but the kind of credential still matters. When the service supports OAuth, the preferred choice is an `mcp_oauth` credential with a refresh token, not a long-lived static token.